**After `resources().add(...)` on a Managed Agents session, the thing it returns is just my file again, right? So I only need to track `file.id()`?**

No, the return value is a separate object. In the Anthropic Java SDK, the beta call `client.beta().sessions().resources().add(...)` gives back a resource with an identifier of its own, read with `resource.id()`. Resource IDs carry the prefix `sesrsc_`:

```java
var resource = client.beta().sessions().resources().add(session.id(), ResourceAddParams.builder()
    .betaManagedAgentsFileResourceParams(BetaManagedAgentsFileResourceParams.builder()
        .fileId(file.id())
        .build())
    .build());
System.out.println(resource.id()); // "sesrsc_01ABC..."
```

So two IDs are in play. `file.id()` names the uploaded file, and `resource.id()` names the resource on the session. Hold on to the `sesrsc_` value if you plan to detach the resource later, because `client.beta().sessions().resources().delete(...)` takes the resource ID as its first argument.